**MCP server over HTTP, client didn't declare a capability I need for this request. Error code and HTTP status?**

Code -32021 with HTTP status `400 Bad Request`. In the Model Context Protocol (MCP) specification version 2026-07-28, the error is `MissingRequiredClientCapabilityError`, and the constant for its code is `MISSING_REQUIRED_CLIENT_CAPABILITY`. A server returns it when processing a request needs a capability that the client left out of the request's `clientCapabilities`, the place where a client declares its capabilities. The status code is a MUST for HTTP, so a server on that transport cannot pick a different one. Don't substitute `MethodNotFoundError` (-32601) here, since that covers methods the server itself does not implement.